**Q: How does billing work for Claude Managed Agents? Flat fee, tokens, something else?**

Claude Managed Agents is priced on consumption, and the bill has two parts. Standard Claude Platform token rates apply to the tokens used. On top of that, Anthropic charges $0.08 per session-hour for active runtime. As a worked example, 10 session-hours of active runtime come to $0.80 in runtime charges, with token charges added at the standard rates. Anthropic points to the Managed Agents docs for full pricing details.